A mistyped profile name makes a request fail in the Anthropic CLI (`ant`) from version 2.17.0, and so does a profile that exists but is not logged in. An exported `ANTHROPIC_API_KEY` or `ANTHROPIC_AUTH_TOKEN` offers no rescue, because such a request ignores both variables. The exception is a credential handed over with `--auth-token-stdin` or `--api-key-stdin`. This strict behavior belongs to requests that carry the `--profile <name>` flag.